**Finding disabled endpoints with a Python script**

Anthropic doesn't announce that it has disabled an endpoint, so a short script can look for them. With an Admin API key in `ANTHROPIC_API_KEY`, iterate over the endpoints and test `state`:

```python
import anthropic

client = anthropic.Anthropic()

for endpoint in client.beta.organization.webhooks.list():
    if endpoint.state == "disabled":
        print(endpoint.id, endpoint.url)
```

An organization with no endpoints gets back an empty `data` array and `has_more` set to `false`. The Python SDK method is `client.beta.organization.webhooks.list()`, part of organization webhooks, in beta on the Claude API.